**Export before reimaging or reassigning a machine**

An administrator preparing to reimage a laptop, rebuild it, wipe a user profile, or give the hardware to a different person should plan an export step ahead of that work. Without one, the user's conversations, uploaded skills, connector registrations, and credentials for the Claude add-in in Office are gone. Claude for M365 holds that data only on the device, with no backup at Anthropic to restore from.